A `github_repository` resource in Claude Managed Agents is written in Python as a dictionary inside the `resources` list of `client.beta.sessions.create`. The example below reads the GitHub Personal Access Token from the environment variable `GITHUB_TOKEN` through `os.environ` and checks out the `main` branch. `type`, `url` and `authorization_token` are required, while `checkout` is optional and defaults to the repository's default branch.

```python
{
    "type": "github_repository",
    "url": "https://github.com/owner/repo",
    "authorization_token": os.environ["GITHUB_TOKEN"],
    "checkout": {"type": "branch", "name": "main"},
}
```